**Gathering scattered files before a competitor teardown**

Freelance designer Ibrahim has a client's competitor material spread over his downloads, his desktop and old email attachments. He wants Claude to see all of it together and leave the finished analysis somewhere he can find it.

In Claude Cowork, the answer is a working folder. Ibrahim drags the files he'll use into one folder on his machine: competitor flow screenshots, the competitors' help-center PDFs, his client's own current screens and the heuristic rubric, which is the list of criteria each screen gets scored against. A folder such as `Competitive / Teardown-Q2` might hold `competitor-a-onboarding.png`, `competitor-b-checkout.png` and `heuristic-rubric.pdf`.

He then gives Claude access to that folder in the Claude desktop app. Claude reads its inputs from the folder and writes the scored teardown back to the same place.